**Q: Several skills in the Claude Small Business plugin sound like they do marketing content. Which does what?**

Three skills cover content, each with its own job:

- `content-strategy` reads your sales data, finds what's selling and what isn't, and drafts a content plan that pushes the winners.
- `canva-creator` builds a campaign from an approved brief, including the posting calendar, social designs, captions and email copy. Its default tools are Canva, HubSpot, Shopify and Square.
- `social-content-engine` keeps your social calendar full of on-brand posts in your voice, ready for your approval.

Nothing posts until you approve it, and generating designs may need a higher plan tier in the connected tool.